**Q: What does the introductory part of the Claude Academy pK–12 educators course cover?**

Three lessons make up that part. In the Claude Academy course "AI Fluency for pK–12 Educators", it is titled "Introduction and AI Fluency framework", and it contains these lessons in order:

1. "Welcome to AI Fluency for educators"
2. "The 4D Framework"
3. "Explore!"

The last of the three, "Explore!", is lesson 4 of the course's 10 lessons and is listed at 1 minute. It comes directly after "The 4D Framework". Once you finish "Explore!", the next lesson is "AI capabilities and limitations", which belongs to a different part of the course called "How AI works".